**Q: My per-team Claude usage numbers add up to more than the whole organization used. I grouped the analytics usage endpoint by `rbac_group_id` and summed the rows. Is this a bug?**

No, the rows are designed to overlap. When the beta endpoint `GET /v1/organizations/analytics/usage` in the Claude API is grouped by `rbac_group_id` (the RBAC group, or team), it applies any-membership semantics. A user who belongs to several groups contributes their full usage to the row of each group; it isn't divided among them. Someone in both a platform team and a data team appears in full in both rows. The named-group rows can therefore sum to more than the organization total.

For the true total, run the same query without `group_by[]`. If you also leave out `time_bucket_width`, you get a single row that aggregates the whole range.